**I'm new to this. I noticed lots of delete tools in ADITUS Evo for Claude, but it can also just read data, right?**

Right. The ADITUS Evo MCP connector, which links AI assistants to the ADITUS Evo event platform, lists read tools whose names start with `get_`. Its Claude marketplace listing shows these:

```
get_article_groups
get_article_groups_by_id
get_article_groups_by_id_article_layout
get_access_classifications_by_id_article_assignments
get_access_classifications_by_id_timeslots
```

Three of them concern article groups: the groups in general, one group by its ID, and the article layout of a given group. The remaining two concern access classifications, retrieving the article assignments or the timeslots that belong to a classification identified by its ID.